Priya is about to book nonrefundable flights for a group of hikers, and the dates depend on when a mountain trail opens. She asked Claude using web search, the Claude app feature that lets supported models such as Fable 5.1 draw on the live internet, and received a clear answer. She wonders whether to pay right away. Claude strives for accuracy, but important information found through web search should still be verified. Every web search response includes citations, so Priya can open the cited sources and cross-reference them to understand the full picture. For a critical decision like this purchase, she should rely on authoritative sources, which in her case means the park agency that manages the trail. She confirms the opening date there before she buys the tickets.